People who work in the Affinity by Canva desktop app and want Claude to take over routine chores need a link between the two programs. That link is the Affinity MCP server, which the Claude marketplace offers under the name Affinity. The marketplace entry sums up its purpose in one line: "Spend more time on your craft by automating repetitive tasks with Claude and Affinity".